**Example 200 response of List Compliance Role Permissions**

The List Compliance Role Permissions endpoint of the Claude API has an example 200 response whose `data` array contains one permission. Its `action`, the action permitted on the resource, is `claude_code`. Its `resource_type` is `organization`, and its `resource_id` is a UUID:

```json
{
  "action": "claude_code",
  "resource_id": "a1b2c3d4-e5f6-4789-a012-3456789abcde",
  "resource_type": "organization"
}
```